An operations engineer at a logistics company is handed a colleague's Zoom meeting-transcript service to deploy and needs to know which settings it cannot run without and which she may skip. The service uses the Zoom RTMS SDK, which receives meeting media after a webhook arrives. The RTMS SDK quickstart in the partner-built Zoom plugin (anthropics/knowledge-work-plugins) lists two required environment variables: `ZM_RTMS_CLIENT` holds the client ID and `ZM_RTMS_SECRET` holds the client secret. Two more are optional. `ZM_RTMS_PORT` sets the webhook server's port, shown as 8080, and `ZM_RTMS_PATH` sets the webhook endpoint's path, shown as `/webhook`.

```bash
# Required
ZM_RTMS_CLIENT=your_client_id
ZM_RTMS_SECRET=your_client_secret

# Optional
ZM_RTMS_PORT=8080           # Webhook server port
ZM_RTMS_PATH=/webhook       # Webhook endpoint path
```

She fills in the first two with the app's real values and sets the others if she wants a particular port or path.